A hackathon organizer has one desktop-controlling agent running and hopes to share it among eight teams at once. Can a single container serve them all?

With the Anthropic Computer Use Demo from anthropics/claude-quickstarts, it cannot. The demo is a deliberately minimal, containerized reference that shows the essential agent loop running against a Linux desktop in Docker with X11 and VNC. Its README flags that the components are weakly separated, and spells out what that means: the agent loop runs in the same container that Claude is controlling, it can only be used by one session at a time, and it must be restarted or reset between sessions if necessary. Teams sharing one container would have to take turns, with the organizer restarting or resetting it between sessions when needed.